**Worked example: a double-charge ticket**

One of the usage examples for the ticket-triage skill in Anthropic's customer-support plugin is a billing complaint:

```
/ticket-triage "I was charged twice for my subscription this month"
```

The skill categorizes, prioritizes and routes the ticket, and it suggests an initial response. Three pieces of its guidance shape how a ticket like this one is handled.

**Before routing.** The check for duplicate tickets and known issues comes first, because the skill lists it as something always done before routing. For the double charge, that includes seeing whether this customer already has an open ticket for the same issue and whether other tickets describe something similar. Under the routing rules, billing inquiries go to Tier 1 (frontline support), while refund requests and complex billing adjustments go to Billing/Finance.

**The first reply.** The billing template opens by acknowledging urgency: "I understand billing issues need prompt attention. Let me look into this for you." What follows depends on the case. If the double charge is straightforward, the reply gives the resolution details. If it is complex, the reply says instead: "I'm reviewing your account now and will have an answer for you within [timeframe]." The bracketed timeframe is filled in for the ticket.

**The handoff.** Internal notes should let whoever takes the ticket next get the context quickly. Suppose the duplicate search found no matching ticket and no known issue. The note records that result, since the skill advises including whatever has already been checked or ruled out so that nobody investigates it a second time.